When an archived credential or vault seems to have vanished from a Claude Managed Agents listing, the default filter is the cause: list calls for vaults and their credentials skip archived records unless asked otherwise. The parameter that brings them back is `include_archived=true`. With or without it, the results arrive in pages, and the most recently created records come first. Vaults, a beta feature, hold per-user credentials that sessions reference by ID.